**`tags[claude_apps][cost_code][]=` in a report URL**

`tags[claude_apps][cost_code][]=` is the URL form of a `claude_apps` filter whose value is left empty, with nothing after the equals sign. Combined with grouping by `actor` instead of by the tag, it makes a Usage and Cost Analytics API report list who has usage with no `cost_code` value.

```
tags[claude_apps][cost_code][]=
```

Your own tag key replaces `cost_code`, and `claude_apps` stays as it is. The report is a beta feature for eligible Claude Enterprise organizations.